**Design note: defaults and overrides for Claude Code interface settings**

Claude Code reads settings from four kinds of file: user (`~/.claude/settings.json`), project (`.claude/settings.json`), local (`.claude/settings.local.json`), and managed settings that an organization deploys. The interface keys `spinnerVerbs`, `statusLine` and `theme` can each go in any of the four. They differ in what happens when nobody sets them.

**Unset means built-in content.** `spinnerVerbs` customizes the verb that rotates in the spinner during a turn. Without it, Claude Code draws on its own list, which includes "Baking", "Architecting" and "Accomplishing".

**Unset means nothing is shown.** `statusLine` runs a command of your own and renders the result below the prompt, with context such as the git branch, the cost or the model. With no value, there is no status line.

**Unset depends on history.** `theme`, listed as **Theme** in `/config`, chooses the interface colors. Its default is `"auto"` until first-run setup is finished, and setup saves whichever theme you pick. From then on, a missing value means `"dark"`.

Two further rules affect which value takes effect. The first concerns older installations. If an earlier version of Claude Code stored `theme` in `~/.claude.json`, that value applies when no settings file sets the key. The same fallback covers `terminalProgressBarEnabled`, the key for the terminal's busy indicator.

The second rule restricts `statusLine`. Only the managed settings value runs when `allowManagedHooksOnly` is on, and the same holds when `disableAllHooks` is set outside managed settings. Under either condition, a status line command in a user, project or local file does not run.